A game developer works in a huge repository hosted on `github.com`. He tries to send his branch off for a deep bug check, and Claude Code tells him the repository is too large to bundle.

For a branch review, ultrareview, the research preview cloud code review in Claude Code, bundles the repository state and uploads it to a cloud sandbox. When the repository is too large for that, Claude Code prompts the user to switch to PR mode, which reviews a pull request. He pushes his branch, opens a draft PR, and runs:

```text
/code-review ultra <PR-number>
```

In PR mode the sandbox clones the pull request from `github.com`, and nothing is uploaded from his machine. The GitHub account connected to his Claude account needs read access to the repository. PR mode works only for `github.com` repositories, and an oversized diff is still refused.